Specifications for Claude Fable 5.2 include a 1M-token context window and a maximum output of 128K tokens on the synchronous Messages API. Input costs $8 per million tokens and output costs $40 per million tokens. Thinking is adaptive and always on: the model decides how much to think, steered by the effort parameter, whose Claude API default is `high`. The reliable knowledge cutoff of Claude Fable 5.2 is June 2026.